**Code review flagged my Sign in with Claude account matching as "trusting the database." The query found the row. What else is needed?**

A database might match addresses that aren't the same, which could let your user into another person's account. For Sign in with Claude (beta), look up accounts by the ID token's `email` claim, ignoring case, then compare every returned address with the claim in your code. Lowercase only the letters A to Z in both, since a built-in case function might also change other letters. Then require the whole addresses to be identical. In Python:

```python
A_TO_Z = str.maketrans(
    "ABCDEFGHIJKLMNOPQRSTUVWXYZ",
    "abcdefghijklmnopqrstuvwxyz",
)


def same_address(claim: str, stored: str) -> bool:
    return claim.translate(A_TO_Z) == stored.translate(A_TO_Z)
```

If the result is false, that account doesn't have your user's address.